"I know I saved the grant report somewhere," says Priya, a nonprofit coordinator with years of nested folders. She remembers one word from the title and that it was a presentation, but not where it lives.

With the Dropbox plugin for Claude, she can ask Claude to look for it. The plugin searches Dropbox files and folders in four ways: by name, keyword, type or location. Priya can therefore give the word she remembers, the kind of file, or the folder she suspects. The plugin can also browse folder and file metadata, meaning descriptive details about an item, such as when a file was last modified. Her request is written in plain language, modeled on an example from the plugin's marketplace listing: "Find the Q4 planning deck in Dropbox."